Keeping an agent from going off the rails once meant scripting its behavior ahead of time: early builders wrote hardcoded, deterministic paths that the agent followed step by step. Anthropic's July 2026 article on the cybersecurity company Outtake and its Recon Agent says such elaborate workflows are giving way to a different approach, which surrounds the agent with memory, tools, skills, and guardrails. The article's name for that supportive environment is a harness.